**I'm drawing a data diagram for our Claude Managed Agents setup and labeling each box with the key that encrypts it. What goes under "our key"?**

Nearly every box. With customer-managed encryption keys (CMEK) on Claude Platform, your key encrypts this Claude Managed Agents (beta) data:

- Agent configurations and environments
- Webhooks
- Sessions and their events
- Memory stores (beta), with their memories and memory versions
- Dreams (research preview)

Give the vault box a different label. Vault credential values, such as OAuth tokens and client secrets, are encrypted with Anthropic's key. Add a note for older records as well: data written before your key took effect stays under Anthropic's key.